**Can a Claude in Chrome Drive cleanup run monthly on its own, even with my laptop closed?**

It can run on a schedule, but not while the computer is asleep. Open Claude Desktop and create a scheduled task containing your Google Drive cleanup prompt, with one added line asking Claude to use Claude in Chrome, the browser extension. Set the task to require your computer. The task works only while that computer is awake and both Claude Desktop and Chrome are open. Under those conditions Claude runs the workflow automatically, scanning for things like new unsorted files and duplicates, and notifies you when something needs your review.